When a RelayOrb reservation is held and needs diagnosing, or a local stdio MCP server has to be recorded or replayed, the RelayOrb plugin in the Claude marketplace has a part meant for that work. The same part handles setting up model routes in RelayOrb and configuring rates and spending limits for apps. It is the component named `relayorb`, written in lowercase.